**I'm handing our Claude Console organization over to a colleague. I tried demoting myself first and got a 400. Did I do it in the wrong order?**

If `error.details.error_code` in the Admin API response is `cannot_remove_last_rbac_role`, then yes. That code means the request would leave the organization without an admin, so it was refused.

Reverse the steps. Make your colleague an admin first, then repeat the request that changes your own role. Both changes use `POST /v1/organizations/users/{user_id}`, and both need a credential that can manage admins, such as the access token you get by signing in with the `ant` CLI as an admin. With IP allowlisting on, send it from an address on the list.